A logistics company's route-explanation service calls Claude through the Anthropic Java SDK. While reviewing its monitoring setup, an engineer notices that the code assembles OpenTelemetry by hand and sets only a tracer provider. Nothing in it says how trace identifiers should be carried in outgoing request headers.

The missing piece is a propagator, the OpenTelemetry component that writes trace context into request headers. OpenTelemetry for Java registers no propagator when it is built in code, so the tracing setup for the Anthropic Java SDK adds the W3C trace context propagator explicitly on `OpenTelemetrySdk.builder()`:

```java
OpenTelemetrySdk.builder()
    .setTracerProvider(tracerProvider)
    .setPropagators(ContextPropagators.create(W3CTraceContextPropagator.getInstance()))
    .buildAndRegisterGlobal();
```

Here `tracerProvider` is the service's existing `SdkTracerProvider`. The engineer adds the `.setPropagators(...)` line ahead of `buildAndRegisterGlobal()` and keeps the whole block before the first Claude API call that should be traced.